Claude Tag on-call is a feature on the Team and Enterprise plans that puts Claude on call with a team for incident response in Slack. Claude can watch the team's monitoring tools and post what it finds, or it can join incident channels and investigate alongside the people working there. The feature doesn't replace the humans on duty. The team keeps its own on-call rotation, and Claude works alongside whoever is on call at the time.